An orchard cooperative's developer wants Claude in the harvest channel to query `api.example.com`, which the workspace refuses. Her first attempt added a permit beside the refusal, at workspace scope, and the calls still failed.

Claude Tag explains this through precedence levels. In an environment that Anthropic hosts, Agent Proxy uses the first level with a matching domain entry or Bundle credential, starting at the channel and then moving to the workspace. Inside that level, a block entry beats any allow entry or credential that also matches, so her workspace-level allow entry lost.

Putting the allow entry in a Bundle attached to the harvest channel works. The channel level then has only an allow entry matching, and the request goes through despite the workspace's block. The Claude Tag API, which manages these entries, is in beta for Claude Enterprise organizations only.